Old sheet-music catalogs reach a choir's librarian as scanned PDFs, and a volunteer developer wants the text. The first attempt ran an encoding command and pasted a huge string into the terminal.

That step isn't needed when calling the Messages API with the `ant` CLI. Put a quoted path with an `@` prefix in the `data` field of a document content block. The CLI detects the file type and encodes binary files as base64 automatically:

```bash
ant messages create \
  --model claude-opus-5-6 \
  --max-tokens 1024 \
  --message '{role: user, content: [
    {type: document, source: {type: base64, media_type: application/pdf, data: "@./scan.pdf"}},
    {type: text, text: "Extract the text from this scanned document."}
  ]}'
```

If you want to choose the encoding instead of relying on detection, `@file://` forces plain text and `@data://` forces base64.